On a support call, Chidi, a solutions engineer at a Claude Enterprise software company, wants a quick look at one plugin release from his terminal without writing a program. A single curl command to the Get Plugin Version endpoint of the Claude Plugins API does it:

```bash
curl https://api.anthropic.com/v1/organizations/plugins/$PLUGIN_ID/versions/$VERSION \
    -H 'anthropic-version: 2026-10-21' \
    -H "Authorization: Bearer $ANTHROPIC_API_KEY"
```

He sets `PLUGIN_ID` to the Plugin's `plugin_`-prefixed ID and `VERSION` to a `pluginver_`-prefixed ID or to `latest`. The key travels as a bearer token in the `Authorization` header, and an Admin API key with the `read:plugins` or `read:org_audit` scope is accepted. The `anthropic-version` header has to be there because this request omits the optional `anthropic-beta: ce-plugins-2026-09-01` header. The Plugins API is available to Claude Enterprise organizations only.